Cancelling the paid individual subscription and deleting the individual Claude account are both needed when someone kept a personal account during a Team upgrade and later decides against having two. Declining the in-place upgrade leaves the personal account next to a separate Team organization. Completing those two steps leaves the person using only the Claude Team plan.